A customer-support desk on Claude Haiku 5.5 has a helper that places its prompt-cache breakpoint, the `cache_control` marker, on whichever message comes last in the request. The developer has just added one-turn reminders, and now the last message is often a reminder. He also wonders whether he could attach a screenshot of the refund policy to it.

The reminders are turn-scoped system messages in the Claude API, sent with the beta `mid-conversation-system-clear-at-2026-08-21`:

```json
{"role": "system", "clear_at": "next_user_message", "content": "Offer the refund form in this reply."}
```

Such a message carries `text` content only, so the screenshot cannot go in it. It also takes no `cache_control` marker. The helper needs one extra rule: when the request ends in a message with `clear_at`, skip it and put the cache breakpoint on the user turn before it.